**Which Claude models have preserved thinking**

Preserved thinking is a property of nine models: Claude Fable 5.2, Claude Mythos 5.2, Claude Mythos 5.1, Claude Opus 5.6, Claude Sonnet 5.6, Claude Fable 5.1, Claude Opus 5.5, Claude Sonnet 5.5, and Claude Haiku 5.5. These models run the prefix check on the Claude API and on some cloud platforms. The check looks at each thinking block that a request sends back and tests whether the content before it (`system`, `tools`, and earlier messages) is still what it was when Claude wrote the block.